Two easily missed events can break an ongoing Messages API conversation with Claude Sonnet 5.6: code drops an empty thinking block from the history, or an MCP server's list of tools changes. Either can fail the check that the API applies to the content before a thinking block that is sent back. For the same reason, a developer who changes tools while migrating from Claude Sonnet 5.5 should apply that change when starting new conversations. The default result of a failed check is the "bound to a different conversation" 400 error.